Before running a tool from a streamed Claude API response, confirm that the stop reason equals `tool_use`; with any other stop reason, don't run it. If the call's block never closed, its input may be truncated, and that block should not be sent back in the following request. A block left open with shortened input is possible when streaming strict tool calls.